Managed Agents lists Claude's multilingual support as Available, for all models, on three platforms: the Claude API, Claude Platform on AWS, and Claude Models on Google Cloud (Anthropic managed). Multilingual support means Claude can process and generate text in most world languages that use standard Unicode characters. These three platforms also list the capability through the Messages API. The other four platforms, Amazon Bedrock, Amazon Bedrock (bedrock-runtime), Claude Models on Google Cloud (Google managed) and Microsoft Foundry, have no Managed Agents entry for multilingual support.